Marta is filling in a comparison sheet of the ways her company could buy Claude Code. One row, about whether data is kept, is blank because she doesn't know whom to ask. That row is about Zero Data Retention, and the answer changes with the provider.

On a Claude subscription, it is available to qualified Enterprise accounts. On the Anthropic Console and on Claude Platform on AWS, it is available to qualified accounts. On Google Cloud (Anthropic managed), it is available on request, so she would contact her Anthropic account representative.

The other three providers send her to a different party. Zero Data Retention for Claude Code is subject to the company's AWS agreement on Amazon Bedrock, its Google Cloud agreement on Google Cloud (Google managed), and its Azure agreement on Microsoft Foundry. For those columns, Marta needs to check the agreement with the cloud provider.